**I'm new to this. Our vendors send invoices all over the place, and I'd like one spot in Dropbox where uploads get collected. Can Claude help me set that up?**

It can, through the Dropbox plugin for Claude, which connects Claude to your Dropbox account. The Dropbox feature you are describing is a file request, which is used to collect uploads. The plugin can create file requests, and it can also inspect them. Your case matches an example in the plugin's marketplace listing, which suggests asking in plain language: "Create a Dropbox file request for vendor invoices."